Sam's front-end team already publishes its tooling to a package registry and would like to ship a Claude Code plugin through the same release process, without mirroring it into another git repository.

The `npm` plugin source covers this. In the plugin's entry in `marketplace.json`, the file that defines a plugin marketplace, the `source` object names the type `npm` and has the fields `package`, `version`, and `registry`. It can point to an npm registry package or to a tarball link.

```json
{
  "name": "ui-helper",
  "source": { "source": "npm", "package": "ui-helper-plugin", "version": "1.2.0" }
}
```

The package is fetched with your npm client and unpacked without running install scripts. If Sam's package currently does setup work in such a script, that step won't happen when Claude Code unpacks it.